`elst_` and `uprof_` prefixes mark two of the three IDs involved in onboarding an end customer to Enterprise Frontier Safeguards (EFS, in beta) on Claude Models on Google Cloud (Google managed). The `elst_` ID belongs to Anthropic's eligibility list and is an input to the profile creation call. The default workspace's ID, such as `wrkspc_01JwQvzr7rXLA5AGx3HKfFUJ`, is the other input. The call produces a user profile whose ID starts with `uprof_`, which the platform stores and sends on every request it makes for that end customer.